**Does a "cancel" click do anything after the budget has paused the agent?**

*New to this. My app has a Cancel button for Claude Managed Agents that sends the TypeScript call below. If a user presses it after the session has paused on its budget, will it fail or change the session's state?*

```ts
await client.beta.sessions.events.send(sessionId, {
  events: [{ type: 'user.interrupt' }],
});
```

Neither. When a session is paused at its budget, meaning all of its threads are paused at the cap, the platform accepts a `user.interrupt` and then ignores it. The event never appears in the session's event list, and nothing about the session changes.

Don't make the button wait for the interrupt to show up in the history, because it won't. The session stays paused until you raise or remove its budget.